A tailoring shop's app lets staff fire several notes at an alterations-planning agent in quick succession. The developer notices that some notes come back with an empty time field and wonders whether they were lost.

They are waiting. In Claude Managed Agents, every persisted event has `processed_at`, an ISO 8601 timestamp set when the event finishes processing. On an event you send, such as a `user.message`, `null` means it is still queued behind earlier events.

Three sent event types are exceptions: `user.define_outcome`, `user.custom_tool_result` and `user.tool_result`. They are processed on receipt and echoed back with `processed_at` already populated. So when the app answers the agent's fabric-stock lookup with a `user.custom_tool_result`, the timestamp is there at once, while a `user.message` sent behind earlier events can still show `null`. The app can label such notes "queued" until the field fills in.